Claude Code can add per-customer attribution to an existing Claude API integration. It proposes a plan, changes your code after you approve that plan, and asks permission before it sends test API requests. Two tasks stay with your team: an engineer should review the new code, and someone must turn on the setting that the final report names, since user profile IDs aren't sent until then. After running `claude update`, start it from the repository that builds your requests with the bundled Claude API skill's `user-profiles` subcommand:

```text
/claude-api user-profiles
```